**What do I have to supply when my Unity app joins a Zoom Video SDK session?**

Two things are named for the join in the Zoom plugin's Unity Lifecycle Workflow document: a topic/session name and a display identity. The step reads "Join session with topic/session name and display identity." It is the third step of the operational sequence, so the app should already have requested its token from the backend and initialized the SDK wrapper and event handlers. After the join, the app moves on to starting and stopping local media through the wrapper's APIs. The Zoom plugin is a partner-built Claude plugin in the anthropics/knowledge-work-plugins repository on GitHub.